# Worked example: one founder's pass through launch-your-agent

Suppose a technical founder wants an internal worker that does a recurring job. They use launch-your-agent, Anthropic's Claude Code skill for building on Claude Managed Agents, and the build unfolds in this order.

**The interview.** The skill asks what the founder wants to build, then scopes a v0, the first version. Ideas too big for the v0 are laid out as an explicit v1/v2 plan.

**The launch.** The v0 goes live in the founder's own account.

**The grading.** The skill grades the result against the founder's own definition of done and iterates.

**The schedule.** This job should run on a clock, so the skill puts it on a scheduled deployment. That step is conditional: it applies only if the task recurs.

**In the Console.** The founder now has a live managed agent comprising an agent, an environment and a graded run, together with the scheduled deployment.

**In the `my-agent/` folder.** Six things are waiting here: the build sheet, the exact API payloads, a resumable launch script, an eval scaffold, an overview page, and a NEXT-DIRECTIONS.md file that lays out v1/v2.

**Later on.** The founder returns and wants to know where things stand, so they type:

```
/wrap-up
```

That command runs the companion skill in `.claude/skills/wrap-up/`, which works right after the build or any time later. The overview page is refreshed, every primitive (building block) the founder now owns is recapped, and the next 1–2 upgrades are suggested.